An architect phrases a question however she likes in a Claude-based tool made only for architects, and the tool shows her Claude's answer as written. The developer might expect the tight focus to make the product non-promptable, one of the two classes that Claude Platform uses for offerings. It does not, because classification depends on what end customers can do. Freely worded questions combined with answers delivered as written make the tool a promptable offering, and the same outcome applies when coverage is confined to the documents of the end customer's company.